Daniel leads a mobile team. In Claude Code, part of a refactor was delegated to a helper, which rewrote several files. He rewound to an earlier prompt and found some of those rewrites still in place.

The helper was a subagent. Subagents edit with Claude's file editing tools, but Claude Code usually doesn't capture their edits in the session's checkpoints, the restore points `/rewind` uses. The outcome depends on how the subagent runs. A skill with `context: fork` running in the foreground edits during Daniel's own turn, so rewinding restores its edits as usual. With any other subagent, rewinding restores only files Claude had already edited in his conversation.

Daniel's helper wasn't a foreground forked skill, so he reverts its edits to the remaining files with version control, such as Git.